**An internal service goes down and Claude Code won't open**

During an outage of the company's policy service, Bartholomew's inbox fills up: developers can't open Claude Code, and nightly scripted jobs have stopped too. His startup program fetches rules from that service and exits with an error when it can't connect.

That program is a `policyHelper`, the executable Claude Code runs to compute managed settings before the first prompt. When its startup run fails, Claude Code prints the reason and refuses to start. The refusal covers interactive sessions, `claude -p`, Agent SDK sessions, background sessions, and most subcommands.

The refusal is deliberate, so resilience belongs in the helper. Bartholomew should have it keep its own cache of the policy, and when the service is unreachable, print the cached `managedSettings` envelope to stdout and exit `0`.